The Clear Street Studio connector, available in the Claude marketplace, lets Claude look up a user's positions, orders and executions in their Clear Street accounts. Its listing specifies that these lookups include event contracts and digital asset orders. According to the listing, the connector is read-only, so it retrieves order information but can't place orders.